**Timeline: additions and removals across Claude Code 2.1.232, 2.1.233 and 2.1.234**

**2.1.232.** This release changed Bash permissions for Cygwin-style symlinks on Windows and for input redirections (`< file`). It also introduced a regression on Windows, where auto mode kept stopping for manual approval on ordinary `cd <dir> && <command> > file` Bash commands.

**2.1.233.**
- The Windows auto mode regression was fixed.
- The symlink and input-redirection permission changes from 2.1.232 were reverted. According to the changelog, "a narrower version will return in a later release".
- GitLab merge request (MR) URLs became supported in the `--worktree` flag and in the `claude agents` view, where MRs display as `!N`.
- TaskCreate/Get/Update/List and TodoWrite, the todo/task-tracking tools, stopped being available on Opus 4.8, Sonnet 5, Fable 5, Mythos 5 and newer models. Setting `CLAUDE_CODE_ENABLE_TODO_TOOLS=1` restores them.

**2.1.234.**
- GitLab support reached the footer and statusline in the form of a merge request badge. A repository needs both a GitLab remote and an authenticated glab CLI, and it then shows MR !N with draft/pending/green states.
- Loading the built-in `claude-api` skill became cheaper in context, falling from ~200k+ tokens to ~25k, because its reference docs load on demand.
- The "Default teammate model" setting was removed from `/config`. Teammates in an agent team use the leader's model unless the spawn names one.

GitLab merge requests therefore arrived in two steps, with URL support in 2.1.233 and the status badge in 2.1.234.